# Claude Tag Bundle credentials and the endpoint that edits them

In Claude Tag, a Bundle can hold credentials. A Bundle credential is a secret for an outside service, such as an internal billing API. When a session sends a request to that service, Claude Tag adds the secret to the request. The session itself is never given the secret. In the Claude API the credential appears as a `BetaClaudeTagBundleCredential` object.

The `bearer` authentication type shows the mechanism clearly. A `bearer` credential sends fixed headers. If the session already put a header with the same name on its request, the credential's header takes its place.

An existing credential is edited with a beta endpoint of the Claude API, Update Bundle Credential:

```
POST /v1/organizations/claude_tag/bundles/{bundle_id}/credentials/{credential_id}
```

Both path parameters have recognizable prefixes. The Bundle's identifier begins with `capp_`, and the credential's identifier begins with `apc_`. An update edits the credential in place, so its `apc_` identifier stays the same, and the response is the `BetaClaudeTagBundleCredential` object.

The request body has four fields, all optional: `allowed_hosts`, `auth`, `display_name` and `path_prefixes`. Any field that the request omits keeps its current value. The fields are accepted or rejected as a group: when one of them is refused, none of them is stored.

One group of credentials lies outside this endpoint's reach. If a credential's `read_only` field is true, it is changed in claude.ai and not through the API call.